A typical Gambit Robotics cooking session begins with Claude reading a recipe from a photo, a URL or voice input and pulling out ingredients, steps, times and temperatures. Claude then structures the recipe into prep steps, cooking steps and components such as protein, sauce and sides. From there it builds a live timeline of actions (add, stir, flip, reduce heat, remove) sequenced across burners, according to Anthropic's case study.